**Citations, effort, fast mode and four more: full eligibility**

Citations, data residency (`inference_geo`), effort (`effort`), search results (`search_results` source), token counting (`/v1/messages/count_tokens`), mid-conversation system messages (`role: "system"`) and fast mode (`speed: "fast"`) are fully eligible in the Claude Messages API for HIPAA readiness and for zero data retention (ZDR). That covers both Legacy ZDR and Enterprise Frontier Safeguards ZDR (EFS ZDR, in beta). ZDR applies to fast mode regardless of the speed setting. Under Legacy ZDR, eligibility extends to a Covered Model, one that otherwise requires 30-day retention, only if your organization qualifies to use that model under the arrangement.